In Claude Code Analytics API output, `customer_type` states the type of customer account and is either `api` or `subscription`. Whichever value appears, the record describes only usage authenticated against your Claude Console organization. The neighboring field `subscription_type` gives the subscription type reported with the usage: `enterprise`, `team`, or `null` when there is none. A record for an API customer with no subscription type includes these values:

```json
"customer_type": "api",
"subscription_type": null
```